Upstream IP validation in Anthropic's MCP tunnel Helm chart (Claude Platform, research preview) is configured with `gateway.config.upstream.allowed_ips` in `values.yaml`. The setting becomes relevant when tunnel routes point at Kubernetes Services inside the cluster. Some managed Kubernetes distributions allocate the Service CIDR, the address range given to Services, outside the standard private ranges, and such clusters may need the key added alongside the routes.